An operations analyst at a publishing house, Mei, is building a request to see who is in the editors' access group. She knows the group as "Editors" and isn't sure what value has to go in the URL.

List RBAC Group Members, a beta organization endpoint of the Claude API, has exactly one path parameter: `rbac_group_id`, a string holding the ID of the RBAC Group (role-based access control group) whose members are wanted. An ID looks like `rbac_group_012rppKaSVsmTo6NqRDXQXNF`. Mei puts the editors' group ID in a shell variable and lets it fill the path:

```bash
curl https://api.anthropic.com/v1/organizations/rbac_groups/$RBAC_GROUP_ID/members \
    -H 'anthropic-version: 2026-10-21' \
    -H "Authorization: Bearer $ANTHROPIC_API_KEY"
```

Each request covers the single group named by that ID, so a second group means a second call with a different `rbac_group_id`. The RBAC Groups API is limited to Claude Enterprise organizations.